**Is it safe to assume that whatever Claude says about a finished async call lands in a `text` block, even if it goes straight on to `wait` for another call?**

No. Picture two async tool calls on the Claude API, a migration and a backup. The migration ends, Claude reports on it, and then calls the `wait` tool for the backup. That report is text written before a tool call.

On some models, text before a tool call, `wait` included, can come back as a `thinking` block. At the default `thinking.display` on those models, the block is empty, so your application might never receive the report as a `text` block. If users must see such reports, give Claude a tool that sends the user a message.